**Q: I edited `SKILL.md` on my MCP server while testing in Claude Code. I figured I could just run the skill again and get the new text. Is there a step I'm skipping?**

There are two. After any fix or edit to a skill on an MCP server that you're testing in Claude Code:

1. Restart your server.
2. At the Claude Code prompt, enter `/mcp`, select the server, and select **Reconnect**.

Then load the skill again, for example with `/docs:<skill>` if you added the server as `docs`. Make sure the `digest` and `size` in the skill's `skills/list` entry reflect the edited file, because Claude uses a file only if it's listed and its bytes match.